**Q: I know exactly what my Claude Cowork scheduled task should do and don't want a back-and-forth with Claude. Is there a form?**

There is. In Claude Cowork, click "Scheduled" in the left sidebar, then "New task" in the upper right, then "Set up manually." The **Create scheduled task** modal asks for a task name, the prompt describing what the task does, the approval mode, and the frequency: hourly, daily, weekly, on weekdays, or manually. Two fields are optional, the model and the folder Claude should work in. Be aware that choosing a folder turns on **Require this computer**, limiting runs to when your computer is awake and Claude Desktop is open. Click "Save" to add the task to the **Scheduled tasks** page.